**Q: Our traffic leaves through a forward proxy, and our Claude Enterprise org uses an IP allowlist. What does that change for a Docker Compose MCP tunnel install?**

Both add a step. Set up the forward proxy first, before the tunnel. You can skip that in two cases: you already did it for this install, or you're following the "Add a host" procedure, which copies the first host's files.

For the IP allowlist, an Owner must add the egress address of the deployment or of its forward proxy. Send them that address early.

The firewall requirement applies with or without a proxy or allowlist. It must allow DNS, plus outbound connections on TCP 443 to the hostnames that MCP tunnels require.